**Auxi: a PowerPoint plugin for Claude**

Auxi is a plugin in the Claude marketplace for working on PowerPoint presentations through auxi. Its listing on claude.com, at claude.com/marketplace/plugins/auxi-auxi-ai, offers an "Add to Claude" link and describes a package made of two parts.

The first part is the auxi connector. The second is a skill that teaches Claude which auxi tool answers which request. A person states what they want done to a presentation, and the skill is the piece that tells Claude which tool fits that request.

That skill is named "auxi", in lowercase, while the plugin itself is listed as "Auxi". Its stated purpose is to operate PowerPoint through auxi, and its description names four kinds of work that it covers on slides and decks:

- editing
- formatting
- checking
- brand-checking

Checking and brand-checking appear as separate items in that list, so the skill is described as handling review of a deck as well as changes to it.

One condition applies to the package. For most tools, the auxi add-in must be running in PowerPoint. The add-in runs in PowerPoint, whereas the plugin is the thing added to Claude. The listing says "most tools", which makes the running add-in the usual requirement without claiming that every tool depends on it.